To keep one hotel chain's traffic correctly labeled, an engineer on a guest-messaging product wrote middleware that blocks unlabeled calls to Claude. The chain has its own workspace, but new services keep bypassing the middleware.

The Claude API can enforce this itself. The label is a user profile, a record with a `uprof_` ID that stands for one end customer. The engineer attaches it by setting `user_profile_id` in the Create Workspace or Update Workspace call. From then on, every inference request through that workspace must carry that ID, and the API rejects a request with a different ID or none.

```python
message = client.messages.create(
    model="claude-opus-5-6",
    max_tokens=1024,
    messages=[{"role": "user", "content": "Draft a late-checkout reply"}],
    user_profile_id=profile_id,
)
```

The Python SDK sends this value as the `anthropic-user-profile-id` header. One cost needs weighing first: deleting an attached user profile requires archiving the workspace, which can't be undone.